`CMA_STORE__CREDENTIALS_ENCRYPTION_KEYS_RETIRING` is a server setting in self-hosted Claude Managed Agents that matters when you restore a database backup after rotating the encryption key. It holds the key that the server had at the time the backup was taken. Its companion, `CMA_STORE__CREDENTIALS_ENCRYPTION_KEY`, holds the newest key. Both settings go in the server's Secret or its `.env` file, and you set them before starting the old server on the restored database. The two-key arrangement applies only if a rotation happened after the backup.